**EFS storage on S3: is CloudFormation mandatory? And how do I check the result?**

No. For customer-owned storage under Enterprise Frontier Safeguards (EFS, in beta), the **Create in AWS** step of the Claude Console's **Connect storage** dialog gives you three choices: **CloudFormation**, **Terraform**, or **Your own tooling**. Select one and create the resources in your AWS account. If you already ran the file from that step, skip ahead to the test.

To check your work, click **Test setup**. Anthropic then examines the bucket, the bucket's key, and the roles for Sealed Safety Data, which is the data that EFS stores in your bucket. Whatever needs fixing appears in a list.